Clarity, examples, XML structuring, role prompting, thinking and prompt chaining are all ways to improve a prompt for Claude, and they are documented together. A developer wondering how to organize a long prompt with XML and a colleague wondering how to use examples end up in the same place. That place is Anthropic's living reference, the recommended starting point for every prompting technique, titled "Prompting best practices".